Something in Arjun's Claude Code setup has gone wrong, and sessions behave oddly from the first prompt. Over months he has added project instructions, plugins, hooks and several MCP servers. His usual way of hunting the cause is to rename config files one after another and restart each time.

Safe mode does that isolation in one step. Claude Code 2.1.169, released June 8, 2026, added the `--safe-mode` flag for troubleshooting:

```
claude --safe-mode
```

It starts Claude Code with all customizations disabled: CLAUDE.md, plugins, skills, hooks and MCP servers. The same release added the `CLAUDE_CODE_SAFE_MODE` environment variable for the same purpose.

Arjun repeats his prompt in safe mode. If the odd behavior is gone, one of those customizations is the likely cause. Since his CLAUDE.md and tools are off in that session, he restarts without the flag to get them back.